A retail holding company owns several brands, and each brand uses Claude under its own child organization. Every month a data engineer gathers usage and spending figures brand by brand and stitches them into one sheet for the finance director.

If the company has Centralized Management, that stitching can be replaced by a single report. An API key with the `read:analytics` scope, created at the parent organization level, can read usage and cost across the parent's child organizations in one report.

The report comes through the Usage and Cost Analytics API, which is in beta and offers more grouping and filtering dimensions than the legacy Usage and Cost API. The engineer should confirm three conditions: the company has Centralized Management, the key is created at the parent organization level, and the key carries the `read:analytics` scope.